A developer who starts a self-hosted Claude Managed Agents worker (beta) and expects files under `/workspace` will find them in whatever directory the process was launched from. The worker, which runs a session's tools on your infrastructure, defaults to the current directory. `/workspace` shows up often because the self-hosted sample code uses it and because Anthropic's cloud sandboxes store skills and repositories at that path. To choose the location explicitly, pass `--workdir` to the `ant` CLI, or set `workdir` on an SDK worker, spelled `Workdir` in Go.